The web app import, which copies data from Claude for Government Web into Claude Desktop, can be run more than once, on the same computer or on another one. Conversations that are already on that computer are skipped. Each run brings only what was in the web app, so it doesn't carry any work you've done since then in Claude Desktop. A conversation that also came in a zip file and that you continued on the old computer can appear twice.